`/setup-claude` is a command in Claude meant for people who are new to the product. It walks them through setting up their first plugin and their connectors. A plugin bundles the skills and connectors for a role, such as Sales, Finance, Legal, or Marketing, into one package, and connectors link Claude to the tools a team uses.

```
/setup-claude
```